**Worked example: fixing one page with Rampify**

Suppose a developer maintains a company site built in code and wants its pricing page to do better in search. The developer uses Rampify, a Claude marketplace plugin for SEO (search engine optimization) and AI search visibility. Each step uses a capability that Rampify's listing states.

**Look at the page.** Rampify can scan a whole site for SEO issues, but here the developer asks for one page. A single call returns every metric for it, among them the clicks, impressions and queries from Google Search Console.

**Check and draft the content.** The developer has the page's content audited against its target keywords. Next come a new title tag, a meta description and JSON-LD schema (structured data markup for the page). Rampify validates what is generated against length and keyword rules.

**Specify the change.** The findings become a feature spec, meaning a description of work that an AI coding tool can implement. The developer or the coding tool makes the change, and the commit is linked back to the spec.

**Verify.** Rampify checks the change with its next scan.

**Measure.** Three kinds of results are available. Search Console performance is one. Conversions by goal are another, and they work with Rampify's tracking script. The third is campaign tracked links, which would apply if the developer promoted the pricing page in a campaign.